Which ID goes first? A developer who maintains the agent of a veterinary clinic's booking system keeps asking this whenever she changes something that sits inside something else, such as a login inside a credential store or a repository inside a session.

In the Ruby SDK for Claude Managed Agents, whose calls sit under `client.beta`, these two update methods have the same argument shape. The ID of the nested object is the first, positional argument, and the ID of its parent follows as a keyword. A credential's parent is its vault, given as `vault_id:`. A resource's parent is its session, given as `session_id:`.

```ruby
client.beta.vaults.credentials.update(
  credential.id,
  vault_id: vault.id,
  auth: {
    type: "mcp_oauth",
    access_token: "xoxp-new-...",
    expires_at: "2026-05-15T00:00:00Z",
    refresh: {refresh_token: "xoxe-1-new-..."}
  }
)

client.beta.sessions.resources.update(
  repo_resource_id,
  session_id: session.id,
  authorization_token: "ghp_your_new_github_token"
)
```

The fields being changed come after the parent keyword in both calls.